**Why changing directories doesn't relocate an MCP header script**

A relative path in an MCP server's authentication command can keep pointing at the same place even after Claude has run `cd` in Bash. In Claude Code this is expected, because the place where the server is declared fixes the directory the command starts in. Using `/cd` shifts that directory in one case only: servers tied to the session's primary working directory. The command in question is the server's `headersHelper`, which Claude Code runs on connecting and whose output it merges into the headers it sends.